**Is copying a session's files out before a manual sandbox stop a harmless precaution? Self-hosted Claude Managed Agents, and I suspect the code in there is bad.**

It has a cost: the sandbox's code keeps running for as long as you copy. Weigh that exposure against what the stop can destroy.

- If the session has ended, stopping its sandbox can delete its files.
- On Kubernetes, when you stop a pod that shows `Terminating`, `/workspace` can go with the pod.
- Memory edits that the worker hasn't uploaded are lost in the manual stop.

Make the decision before you run any stop command, since the files may be gone afterward. If they are worth the extra running time, copy first and then stop. If they aren't, stop right away.